Claude Tag's federated connections, which are the gateways, AWS roles, Google Cloud identities, and authorization servers set up under Federated agent access, depend on where Claude runs. They need an Anthropic-hosted environment. In a self-hosted environment, Claude can't use them, so an admin who plans to rely on a federated connection has to have that work run in an environment that Anthropic hosts.